**Checklist before creating a session that may start workflow runs**

Use this list when launching a Claude Managed Agents session (beta) whose agent has dynamic workflows on. A workflow run is a job that the agent plans itself and executes with many agents. The SDK sets the `managed-agents-2026-04-01` header automatically on `client.beta.sessions.*` calls.

- **Is the budget in the create request?** Creation is the only time to add a session budget, which caps spend for the session and its runs together. Once set, it can be raised or removed, and either action resumes runs that paused when the session reached it.
- **Is the amount in cents?** A `max_list_cost.amount` of `"25000"` allows $250.00. Someone who reads it as $25,000 is off by a factor of 100.
- **Are all custom tool names free of `ant__`?** Session creation fails with a 400 when such a tool exists on the session's agent (with overrides applied), on a roster agent that it delegates to, or on an agent in `workflows.predefined_agents`. A session that is still running from earlier proves nothing here, because existing sessions continue regardless.
- **Does progress tracking read events?** There are no webhooks for `workflow_run.*` events. Read them from the primary thread's stream, or list the session's events.
- **Does the interface rely only on what the client can see?** The workflow and the agent's calls that start and manage runs are hidden from it. A progress display can use the `phases` in `workflow_run.created` together with `workflow_run.phase_started` and `workflow_run.phase_ended`.